# Worked example: reconciling a January 2024 checking account in Claude Cowork

A user opens Cowork, a workspace in Claude, provides a checking account statement export and a current chart of accounts (the list of accounts used in their books), and asks Claude to match transactions and prepare fixes.

**Before the work starts.** Claude may ask clarifying questions about the accounts and then lay out a plan in the sidebar for review. That exchange makes the reconciliation more thorough and the output more complete.

**The response.** Claude shows its reconciliation logic, the specific discrepancies, and correctly formatted journal entries ready for review. In this example the statement has 147 transactions, $45,230.00 in deposits and $38,892.45 in withdrawals. Of those transactions, 128 (87%) match existing categories, 13 need new categorization, and 6 have discrepancies requiring journal entries. The discrepancies include:

- a bank fee not recorded, $35.00
- missing interest income, $12.45
- a duplicate payment, $234.00

Claude prepares 13 journal entries totaling $2,563.23 in adjustments. All of them balance and use the IDs from the user's chart of accounts.

**Follow-ups.** Once the entries have been reviewed, the user asks for a file that their accounting system can import:

> These entries look correct. Please export them as a CSV file I can import.

A second request produces a formal report for the records or an auditor:

> Create a reconciliation summary document I can save for my January records.

A third looks for recurring recording problems so that the root cause can be fixed:

> Which expense categories needed the most adjustments? Are there patterns I should address in how I record transactions?